**Q: I've got a long list of sessions in Claude Code's agents view. How do I narrow it down to the one I want?**

Use the `n:<text>` filter, which Claude Code 2.1.287 added to the agents view. Type `n:` followed by your text, and it matches session names and tasks. With that release, a filter also shows matches that sit in collapsed sections, and pressing Enter opened the first match.

The Enter behavior changed one version later. In Claude Code 2.1.288, Enter on the `n:` filter opens the session whose name matches best instead of the top row. That release also added Ctrl+F to find a session by name.